The timing of `session.usage` events in Claude Managed Agents (beta) follows idle transitions. No timer drives them. Two occasions produce this event, which carries the session's cumulative usage snapshot:

* The session is about to go idle. The event comes immediately before that transition, and the stop reason makes no difference.
* A thread pauses because it has hit a session budget, the cap on the session's spend.

Code that consumes the event should expect it at those moments instead of at regular intervals.